**My Claude Code session went down a bad path several turns ago. I assume my only option is `/clear` and starting over?**

There is a less drastic option. Tap **Esc twice** (Esc, Esc) to open the rewind/checkpoint menu, then roll back to an earlier point in the session. By contrast, `/clear` wipes the conversation history and starts fresh, keeping only project memory such as `CLAUDE.md`. If you prefer a typed command, `/rewind` rolls the conversation, your code, or both back to an earlier checkpoint. A single Esc only interrupts Claude's current response, so the menu needs the second press. Since terminals and IDEs handle shortcuts slightly differently, `?` shows the exact list for your environment.